# Glossary: terms for working with the SDK thread helper

These terms apply to message threads, a beta feature of the Claude Messages API. They are unrelated to session threads in Claude Managed Agents.

**Message thread.** A conversation that the API keeps for a short time, so that later turns send only new messages.

**SDK thread helper.** An SDK object that runs a thread for you. It puts the `message-threads-2026-08-12` beta header on every request that uses the thread.

**Create request.** The request with `"thread": {"type": "create"}`, the full conversation, `system` and `tools`. The helper sends one on the first turn.

**Continue request.** A later request that names the previous response `id` and carries only new messages. The helper leaves out `system` and `tools`, since the thread keeps the values from the create request.

**Replay.** One resend of the full conversation in a new create request. The helper performs it automatically when a continue request fails with `thread_not_found`, `thread_already_continued` or `thread_continue_in_flight`.

**Staged message.** A message added without sending, through `thread.append(...)` (C#, Go: `thread.Append(...)`; PHP: `$thread->append(...)`), or given when the helper is created. A refusal leaves it staged, and the next turn's create request includes it. When a staged message is the reason for the refusal, start a new thread from the params with that message removed.

**Params.** The fields and conversation needed to start a new thread, read as `thread.params` in Python.

**Empty send.** A call to `send()` with no messages (`Send()` in Go and C#, `send_message()` in Ruby). It resumes a response that stopped with `pause_turn`.